**Cloudinary plugin: sample requests for editing, docs and workflows**

The Cloudinary plugin for Claude has a listing on claude.com that suggests several prompts. For image editing it offers "Remove the background from my hero image and replace it with a gradient". For documentation it offers "Show me the Cloudinary docs for video transcoding options". For automation there is "Set up a Mediaflow to auto-optimize images on upload", where Mediaflows are automated media workflows.